Claude Fable 5 differed from its predecessors in three behaviors, according to Yusuke Kaji's team at Rakuten in a July 2026 Anthropic article. It re-checked its own assumptions when the state of a task changed midway and corrected them before acting. It returned to first principles at each step, re-validating against the original intent without being told. It also matched the team's taste on ambiguous calls, even with minimal guidance.